# Worked example: a workflow run hits the session budget

A developer uses Claude Managed Agents (beta) to review several hundred contracts. The agent starts a workflow run, a background execution of a program that spreads the work over many agent threads. Partway through, the run pauses and the session goes `idle` with the stop reason `budget_reached`.

**First attempt.** The developer sends a `user.message` asking about progress and gets a 400. In this state, messages are refused until the budget is raised or removed.

**Second attempt.** One session update goes out with a higher `budget` and a changed `agent`. It returns 400 with `error.details.error_code: "workflow_run_open"`. A paused run is still open, the session's `agent` cannot change while any run is open, and the `budget` field is rejected with the rest of the request. Editing the underlying agent would be accepted, but this session would keep its own copy.

**Third attempt.** The developer raises the budget alone. The run resumes, because only the budget had paused it. Had an interrupt paused it too, the budget change would not have resumed it, and the next step would be a `user.message` asking the agent to continue its runs.

**Why delay matters.** Lifetime keeps elapsing during a pause. Left long enough, the paused run would have ended with `timeout_error`, since a paused run ends on its own only when its lifetime passes.

**Changing the agent after all.** The developer now sends a `user.message` asking the agent to stop its runs. The run's `workflow_run.status_ended` arrives with `result` `{"type": "stopped"}`. With every run ended, open runs no longer block the `agent` update.